Before automating network changes for a veterinary clinic's appointment assistant, a developer asks a simple question: if the script saves a typo on Saturday, can an admin repair it from home?

The Claude Admin API's IP allowlist endpoints (beta, header `anthropic-beta: admin-ip-allowlist-2026-10-22`) answer that. While the allowlist is on, `GET /v1/organizations/ip_allowlist` returns:

```json
"enforcement": {
  "type": "enabled",
  "admin_access": { "type": "any_address" }
}
```

`any_address` means admins or owners can open the settings page from any address, if that page is available to the organization. The developer should try it from an unlisted address before counting on it. `listed_addresses_only` means the page opens only from an address on the list.

There is a second route: a credential that can replace the list can repair it from an address that is still listed. When both routes fail, Anthropic support is the remaining option.